`compact-2026-09-04` is the beta header for on-demand conversation compaction, which the Messages API gained on the Claude API on September 14, 2026. The flow has three steps:

1. Send a request with the header and the top-level `compaction` parameter.
2. Receive a signed `compaction` block that summarizes the messages you sent.
3. On later requests, put that block first, in place of those messages.